Merchant analysis that has to work on the Anthropic API, Vertex AI, Bedrock, Foundry, and in-house gateways alike can run inside the business's own infrastructure and hand back a plain tool result. In Claude Commerce Agents, with `enable_analysis` on, the method that does this is `MerchantBackend.execute_analysis_query`. The repository's retail example uses it and leaves the code execution sandbox unmounted unless `MERCHANT_ANALYSIS_CODE_EXECUTION=1` has been set.